**I moved a project over from the old Claude Science desktop app. I heard imported chats can't be shared, so is the project stuck with me too?**

No. Chats added from the desktop app can't be shared with a chat's **Share** button, but projects added from it can be shared like other projects. On Team and Enterprise plans, open the project in Claude and select **Share**.

Check the project's files before you do, because teammates can see them. In a project added from the app, the files include your chats' titles, code, and outputs. They also include any chats or project memories that came over as files. Some content from your old chats can therefore reach teammates through the project, even though the chats themselves can't be shared directly.